**Question:** My team maintains a C# service that calls Claude through Anthropic's C# SDK, and we want to move it to version 13. I cloned the anthropics/anthropic-sdk-csharp repository expecting a list of upgrade steps in there, but all I found was a one-line pointer. Did I get a bad checkout?

**Answer:** Your checkout is fine. The migration note in the anthropics/anthropic-sdk-csharp repository contains no upgrade steps of its own. It only directs you elsewhere: to upgrade to version 13 of the Anthropic C# SDK, you follow the migration guide in the Claude API docs. Open that guide and work through it for your move to version 13, rather than searching the repository's note for instructions.